**Q: I've written a handler for the server's verdict under the auto permission policy in Managed Agents. It covers allow, ask and deny and throws on anything else. That's exhaustive, isn't it?**

No, throwing on anything else is a mistake. In the beta Claude Managed Agents API, that verdict is `BetaManagedAgentsAgentAutoEvaluatedPermission`, the server's per-invocation judgement under the auto permission policy. It lists three variants: `BetaManagedAgentsAgentAutoEvaluatedPermissionAllow`, `BetaManagedAgentsAgentAutoEvaluatedPermissionAsk` and `BetaManagedAgentsAgentAutoEvaluatedPermissionDeny`. However, it is an open union, meaning clients must tolerate unknown variants, so your handler needs a path for variants it doesn't recognize.

One guarantee helps when reading it: the judgement's type always equals the top-level `evaluated_permission` on the same event.